**Does BlueFlame AI expect AI to eventually take part in investment decisions themselves?**

Yes, as a forecast with conditions attached. CTO Ed Chu said in Anthropic's case study of BlueFlame AI, "As teams get more comfortable with the technology and it improves, we see AI playing a bigger role in the investment decision process itself." The larger role therefore depends on growing comfort among teams and on better technology. BlueFlame, which uses Claude to give small investment teams institutional-scale analysis, sees AI as key to leveling the playing field in investment analysis.